TestChimp MCP, a QA platform listing in the Claude marketplace, includes four tools with "bot" in their names: `ack-bot-events`, `get-bot-compat`, `get-bot-credentials` and `get-bot-profile`. It also has two meeting tools, `get-meeting-set` and `get-meeting-transcript`. Further entries in its tool list are `approve-agentwatch-pairing`, `get-manual-session-details`, `get-batch-view-url` and `get-last-run-workflow-detail`.